Which arguments does the call take? A developer writing a log-analysis daemon in Rust keeps asking this while wiring an agent in to investigate odd error bursts, and reading through source files one by one is slow.

The Anthropic Rust SDK lists its method signatures in `api.md`, inside the `anthropic-sdk-rust` repository (`https://github.com/anthropics/anthropic-sdk-rust`). That file is the place to check before writing a call to Claude Managed Agents, the Claude Platform feature made of agents, sessions and environments, which the SDK supports in beta.

In Rust, `beta` and `agents` are both method calls:

```rust
client.beta().agents()
```

The related types follow the `BetaManagedAgents*` pattern, so searching for `BetaManagedAgents` narrows the results to the part of the SDK that the daemon needs.